The resume warning for Pro and Max plans was added in Claude Code 2.1.304 on October 19, 2026. It appears when resuming an inactive conversation would use a noticeable share of your 5-hour usage limit. The warning offers two choices. You can resume anyway, or you can start a new conversation, in which Claude can look up the previous one if you refer to it.